# Order of operations for a custodian read in `/pre-meeting`

When a custodian such as Schwab is connected, the `/pre-meeting` skill in Claude for Financial Advisors tells Claude to proceed in this sequence.

1. **Establish the accounts.** A custodian can identify accounts and their owners but not households. Claude finds the household's accounts first, as the plugin's `partials/rules/account-only-systems.md` rule directs, and the read later goes out with the accounts the advisor confirmed.

2. **Check whether a book-of-record question is due.** The book of record is the one system that supplies figures both the custodian and a portfolio platform report. With no portfolio platform connected, the custodian's read carries both the shared and the custodian-only groups. The same holds when the portfolio system only runs reports: nothing is asked, and its reports still run for what a custodian doesn't report.

3. **Ask neutrally.** If the question is due, Claude says what each option gives and recommends neither. A custodian's figures stop at the accounts it holds, so totals are partial for a household with accounts elsewhere.

4. **Hold the custodian-only read until the answer arrives.** It then goes out in the same parallel pull as the shared group's read. If the advisor picked the portfolio platform, the custodian is read for the custodian-only group alone.

5. **Read the custodian-only data.** This group is always read. It covers accounts (masked account number, registration type, account title, date opened), recurring and upcoming transfers (direction, amount, frequency, next date, status), and open alerts that need a reply or are marked urgent.

6. **Filter the alerts.** Only those tied to one of the household's accounts qualify. Firm-level and master-account items stay out, urgent or not, and so does any alert that neither needs a reply nor is urgent.